**Flash cards: numbers from the Claude Platform's July 2026 releases**

**50.** *What does it cap?* The events in `initial_events` on `POST /v1/sessions`, the call that creates a Claude Managed Agents session. The field arrived on July 22, 2026 and accepted `user.message` and `user.define_outcome` events. When the list is non-empty, the agent loop starts in the creating call and no send-events request has to follow.

**7 days.** *What does it decide?* Whether Anthropic emails a key's creator ahead of expiration. Under the key expiration feature of July 8, 2026, the email went out for keys with a lifetime of 7 days or more. Code reads the expiration from `expires_at`, which the Admin API reports in List API Keys.

**Four and three.** *What do they count?* The webhook event types added to Claude Managed Agents on July 22, 2026: four `environment.*` types and three `memory_store.*` types. An application subscribed to them reacts to environment and memory store lifecycle changes without polling.

**0 and 1.** *Where are they the only values?* In the `depth` parameter of `GET /v1/memory_stores/{memory_store_id}/memories` under the `agent-memory-2026-07-22` beta header, added July 2, 2026. Omitting `depth` was also allowed, and other values returned `400`. Under that header `path_prefix` needed a trailing `/` and matched whole path segments instead of a substring, so `/team/` does not select `/team-archive/plan`.

**Two codes, two initiators.** *Which events?* The `cmek_preserve` events in Access Transparency, which record CMEK content preservation. Their documentation gained the reason codes `policy_violation_investigation` and `csae_report` on July 10, 2026, together with a filter example and an example event payload. It also clarified that an event is written whether a human reviewer or an automated safety pipeline initiated the preservation.